**Q: What exact math does the Zoom Video SDK Windows guide use to get RGB from YUV? I've got the three values per pixel and need the coefficients.**

It uses an integer BT.601 conversion. The UI Integration Guide for Zoom Video SDK Windows, part of the partner-built Zoom plugin in Anthropic's knowledge-work-plugins repository, first offsets the inputs: C is Y minus 16, D is U minus 128 and E is V minus 128. Each colour channel is then a weighted sum plus 128, shifted right by 8 bits. Red uses C and E, blue uses C and D, and green uses all three.

```cpp
int C = Y - 16, D = U - 128, E = V - 128;
int R = (298*C + 409*E + 128) >> 8;
int G = (298*C - 100*D - 208*E + 128) >> 8;
int B = (298*C + 516*D + 128) >> 8;
```